**Q: What kinds of mistakes will the hook linter in plugin-dev look for in my script?**

The plugin-dev toolkit's `hook-linter.sh` makes ten checks on a Claude Code hook script:

1. Presence of a shebang, the opening line such as `#!/bin/bash`
2. Use of `set -euo pipefail`
3. Reading input from stdin
4. Proper error handling
5. Variable quoting, for injection prevention
6. Exit code usage
7. Hardcoded paths
8. Long-running code
9. Error output going to stderr
10. Input validation

To apply them, give the linter the path of your script:

```bash
./hook-linter.sh my-plugin/scripts/my-hook.sh
```